A prototyper's demo works on her laptop, where a local settings file holds her real values. She plans to commit that file to the anthropics/claude-code-playground repository so other people can start the demo without hunting for variable names.

The repository's pre-flight checklist, `_template/PREFLIGHT.md`, asks for a different approach. An entry must run from a clean checkout by following its README with placeholder configuration only. Required environment variables are documented in a `.env.example`, never a real `.env`.

She creates a `.env.example` that lists each required variable with a placeholder and keeps her real `.env` out of the entry. The "Run it" part of `_template/README.md` has room for requirements and numbered steps, so she fills those in. Then she makes a fresh checkout and follows only her README to confirm that the entry runs.